# How to watch one subagent live without missing its first events

This procedure is for Claude Managed Agents (beta, header `managed-agents-2026-04-01`) with the Python SDK. In a multiagent session each agent runs in a session thread. The primary thread receives the critical events by proxy, but an agent's reasoning and tool calls are examined on that agent's own thread.

**1. Connect to the thread itself.** Its stream is at `/v1/sessions/{session_id}/threads/{thread_id}/stream`.

**2. Ask for previews on this connection if you want them.** The `event_deltas[]` parameter, the same one that the session-level stream takes, previews text while the model generates it. Previews cover only the thread a connection reads, and those of a child never show on the session-level stream.

**3. Fetch the history after the stream is open.** A thread stream doesn't replay what happened earlier. For a thread in a workflow run, the list may also be empty just after `session.thread_created`, since the server writes the first event later. Opening the stream first covers both gaps.

**4. Drop duplicates by `id`.** Ignore any streamed event that the list already returned.

```python
with client.beta.sessions.threads.events.stream(
    thread.id,
    session_id=session.id,
) as stream:
    seen = set()
    for past in client.beta.sessions.threads.events.list(
        thread.id,
        session_id=session.id,
    ):
        seen.add(past.id)
        print(f"[{past.type}] {past.processed_at}")

    for event in stream:
        if event.id in seen:
            continue
        match event.type:
            case "agent.message":
                for block in event.content:
                    if block.type == "text":
                        print(block.text, end="")
            case "session.thread_status_idle":
                break
```

The live loop prints the `text` blocks of each `agent.message` and ends at `session.thread_status_idle`, the event showing that the agent awaits input.